Between classes, a chemistry teacher named Hana wants her lesson-prep checklist on screen inside Claude, where she can tick items off. She has already connected her task tracker.

Her tracker has an interactive connector, which shows an app from the service in the conversation. The steps are the same in claude.ai, the Claude desktop app, and Claude for iOS and Android:

1. Select **+** in the message box and find the connector under **Connectors** or **Plugins**. On iOS and Android, **+** opens a menu where she selects **Connectors**. If the toggle is off, turn it on.
2. Ask for something it can show, such as "Show my open tasks".
3. If Claude asks to approve the tool, select **Allow once**, or **Always allow** so that Claude doesn't ask about that tool next time.

Hana can then work in the app, with actions that depend on the connector.